A console program that shows what Claude said has to look inside the response object first. With the Anthropic Java SDK, the Claude API's output sits in content blocks held by the returned `Message`. The program streams those blocks, narrows them to the ones containing text, and writes each one out. Three calls do this work in turn: `response.content()` supplies the blocks, `.flatMap(block -> block.text().stream())` narrows them, and `textBlock.text()` provides the value to print.

```java
// response is the Message from client.messages().create(params)
response.content().stream()
    .flatMap(block -> block.text().stream())
    .forEach(textBlock -> System.out.println(textBlock.text()));
```